**Q: Can I attach a note to a tool approval in Claude Managed Agents? I saw `deny_message` and figured it works as a general comment field.**

It doesn't. In a `user.tool_confirmation` event, the event that approves or refuses a pending tool execution, `deny_message` is allowed only when `result` is `"deny"`. Leave it out of `"allow"` confirmations. Its purpose is to give context for a denial, it is optional even then, and it holds up to 10,000 characters. A body for the Claude API's beta Send Events endpoint (`POST /v1/sessions/{session_id}/events`) looks like this:

```json
{
  "events": [
    {
      "type": "user.tool_confirmation",
      "tool_use_id": "<id of the tool-use event>",
      "result": "deny",
      "deny_message": "Run the tests before making this change."
    }
  ]
}
```